**Q: I assumed Claude Code physically can't write outside the folder I launch it in. Is that true?**

It isn't a hard wall. In Manual mode, Claude Code asks you before its file tools read or write outside the folder where it was started and that folder's subfolders. It does read and write some of its own files, such as auto memory files, without asking. This working directory boundary is a permission prompt, so a Bash command that you approve can still write anywhere your user account can. To restrict Bash commands at the operating system level, turn on sandboxing, configured with `/sandbox`. If you have the opposite need and want Claude Code to read another folder without the prompt, add that folder as an additional directory.